The Product Management plugin for Claude Cowork helps with writing feature specs, planning roadmaps, and synthesizing user research. It also supports keeping stakeholders updated and tracking the competitive landscape. Its skills include `/metrics-review`, a starting point for explaining why a product metric moved. The plugin is optional for that job: if an admin manages plugins and this one is not available yet, the metrics narrative prompt still works without it.